For offline UI tests, the developer of a tax-form explainer wants a fake stream that replays events in a realistic order. His first fixture repeats the "running" status before every model call, and he is unsure where the finished message sits.

In Claude Managed Agents, a turn opens with a single `session.status_running` event. With event deltas (beta, header `managed-agents-2026-04-01`) previewing `agent.message`, each model request in a turn that completes normally then produces, in order:

1. `span.model_request_start`
2. `event_start`
3. The `event_delta` events, one per text fragment
4. The buffered `agent.message`
5. `span.model_request_end`

The fixture should emit the status once and repeat the five steps per model request. On the wire, the previewed portion is interleaved with the connection's other buffered events. A second fixture should omit the buffered message, which might never arrive after an error or interruption.